# Buyer's briefing: purchasing Legora through the Claude Marketplace

**The product.** Legora appears on the Claude Marketplace under the label "Legal work platform | Powered by Claude." Its listing says that users can run legal matters end to end, working across jurisdictions and languages.

**The purchasing route.** The Claude Marketplace is a channel for buying Legora. If your organization already holds an Anthropic commitment, that commitment can be applied to the purchase. The listing asks organizations to contact the team in order to find the path that suits them.

**What triggers the terms.** Four actions count as agreement: purchasing, deploying, accessing, or using the product. Any one of them is enough, so the terms are not limited to the act of buying.

**What you agree to.** Two sets of terms are named:

- the provider's terms of service;
- the terms of any applicable open source software licenses bundled with the product.

**Who stands behind the description.** Providers are responsible for their product descriptions and product content. The listing adds: "Anthropic does not warrant provider content is accurate, complete, or error-free." Statements about what Legora can do, including the claim about running matters across jurisdictions and languages, should therefore be read as the provider's description, even though the listing is hosted on the Claude Marketplace and the platform is powered by Claude.